After taking over a Google Cloud project from a colleague, Obinna wants to see which keys and buckets its regions have retired for Claude on Google Cloud's Agent Platform. The handover notes don't say.

The Claude API's beta Google-managed project data controls list them. The response of `GET /v1/organizations/providers/google/projects/{project_number}/data_controls` (header `anthropic-beta: google-managed-data-controls-2026-09-01`) contains `retired_keys` under `cmek`, the encryption key control, and `retired_buckets` under `storage`, the bucket control. Both arrays appear whether the control's type is `enabled` or `disabled`, and both are sorted with the earliest `expires_at` first.

A retired key entry has `external_key_id` (`ekey_...`), the `region` that retired it, and `expires_at`, the RFC 3339 time when the entry is removed. A retired bucket entry has `bucket_name`, the `project_number` of the project holding the bucket, `region` and `expires_at`.